When a holiday promotion ends, a Ruby developer at a candle-subscription business wants the festive helper turned back into a blank slate for the next campaign. His plan is to empty its title, its model choice, its instructions and its summary.

Only half of that plan can work. An agent in Claude Managed Agents (beta) always needs a `name` and a `model`, so an update may replace either one with a new value but can never clear it. He can rename the agent to something neutral instead.

The system prompt and the description behave differently. Whatever he sends replaces the stored text, and passing `null` clears it. In the Ruby SDK the null value is `nil`, and the system prompt field is spelled `system_`, while other callers such as Python write `system`. The summary goes in `description`.